Marcus sells commercial cleaning contracts. He can explain his best kind of customer in a sentence, something like office managers who choose vendors for growing companies, but he has no names and doesn't know whom to call first.

That sentence is the input that `prospect` takes. This component of the RocketReach plugin for Claude Code and Cowork lets a user describe an ideal customer in plain English. In return, as the plugin's Claude marketplace listing states, the user gets "a ranked table of decision-makers with verified contact data." Marcus would write out his description in ordinary words and receive the table. The ranking gives him an order to work through, the focus on decision-makers matches his need for people who choose vendors, and the contact data gives him a way to reach them.